"We buy it through AWS, so the chats stay with Amazon, right?" A finance manager puts the question to Kenji, the IT generalist at a media agency, after seeing the provider name in their desktop app's setup notes: Claude Platform on AWS.

Kenji has to correct the assumption. When Claude Desktop on third-party (3P) uses Claude Platform on AWS as its provider, conversations are sent to Anthropic. The same holds for the Claude API and for Claude Models on Google Cloud (Anthropic managed).

The mix-up comes from similar names. Amazon Bedrock and Google Cloud's Agent Platform are separate provider options, and for those two the cloud provider governs data handling at the inference endpoint. A cloud vendor's name in the provider title doesn't settle the question, so Kenji checks exactly which provider the deployment is configured with before he describes where conversations go.